After a finished build, a consultant searches his cloned project folder for the files describing the run and finds none. They were saved elsewhere on purpose. The knowledge-wiki quickstart in anthropics/claude-quickstarts never writes run records into the repository, because those records hold the contents of the documents. By default they go under the system's temporary directory, at `/tmp/knowledge_wiki-<uid>/runs/`, which is readable only by the user. If he would like them in a location of his choosing, he sets the `COOKBOOK_RECORDS_DIR` environment variable to that directory:

```bash
export COOKBOOK_RECORDS_DIR=...
```

The records are also saved when the kernel is interrupted, since the `finally` block of the "Run the build" cell saves them once the run has ended.